**What do people actually use Cove for? Is it only a work tool?**

Cove, a visual workspace for collaborating with AI that is built on Claude models, is used for both personal and work projects, according to co-founder Stephen Chau. In the Cove customer case study on claude.com, he said: "Just some examples include planning kids' birthday parties, building exercise and meal plans, working on business plans, finding sales prospects, designing home renovations, and more." His list runs from household and family planning to business tasks such as sales prospecting, and he offered it as a sample of uses.